"Who actually decides what gets stopped, us or the AI vendor?" A board member at a food distributor asks this while the head of security presents a plan to add screening to the company's Claude Enterprise deployment.

With inference hooks, the organization decides. Anthropic announced this inline data loss prevention (DLP) feature for Claude Enterprise on August 5, 2026, in beta. The organization's own DLP server makes the call to block or allow a piece of content, and Claude enforces that decision in real time, blocking unapproved content before it reaches Claude. The work is divided in two: the distributor's server returns the verdict, and Claude carries it out. The head of security can therefore answer that the decision rests with the server the company chooses, and that enforcement comes before the model sees the content.